**Q: We submitted the wrong batch by accident and I want to stop it. What access does that take?**

Stopping it means canceling it, and on Claude Models on Google Cloud (Anthropic managed) the cancel route needs `messageBatches.cancel`:

```
POST /v1/messages/batches/{message_batch_id}/cancel
```

Don't confuse that with its two neighbors. `messageBatches.create` authorizes `POST /v1/messages/batches`, and `messageBatches.delete` authorizes `DELETE /v1/messages/batches/{message_batch_id}`. Neither one authorizes the cancel route. Among the predefined roles, `roles/claude.user` and `roles/claude.admin` carry all three permissions. `roles/claude.viewer` carries none of them, so a viewer who tries to cancel gets an HTTP 403 error from Google Cloud.